A maintenance manager reads a cause beside a stoppage in the morning report and needs to know whether anyone checked it at the machine.

The `breakdown-to-next-report` skill in Anthropic's Claude for Manufacturing plugin records this in a field called `technician_step`, which takes three values:

- `confirmed`: the technician came back with a confirmed or corrected cause.
- `pending`: the chain is waiting on the technician.
- `skipped`: the record was folded in with no technician step, as in a test, a demo, or "put it in the report now".

The output states the value in one line, and the report carries it beside the cause. The skill's reason is that "cause proposed, technician step skipped" reads differently from "cause proposed, technician still working". The manager can see from that line which case applies.